Appointment confirmations for a chain of hair salons are drafted through the Claude API. They are simple texts, so a developer plans a shared helper that switches reasoning off, or rations it to a small token count, on every request and for any model the company uses.

That helper can break requests. It edits the `thinking` configuration, and some current Claude models reject a disabled or budgeted `thinking` configuration with a 400 error. Neither change is a safe default for saving money, so the developer needs to check what the specific target model accepts before touching `thinking`.

The control meant for shortening reasoning is the effort parameter, `output_config.effort`, on models that expose it. Where thinking is always on, effort is the main control over thinking spend. The two settings also interact: some `thinking` settings reject the top effort levels with a 400.